**Porting a PDF payload from raw JSON to the C# SDK**

*Our old code hand-built the Claude API request body, with a type field, a media type field and the data. Now that we're on the official C# SDK, I figure all three still have to be copied onto the source object. Correct?*

Two of the three can go. `Base64PdfSource`, the C# type for a base64-encoded PDF, populates `Type` with `"base64"` and `MediaType` with `"application/pdf"` without any help from you. The one value left for your code to provide is `Data`, the base64 string holding the file:

```csharp
new DocumentBlockParam
{
    Source = new Base64PdfSource { Data = base64String },
}
```

The `DocumentBlockParam` wrapping it is the content block that carries the document in a user message. Those automatic values describe `Base64PdfSource` specifically, which is one of five source variants the block accepts.